Default effort is the level a Messages API request runs at when it omits the `effort` parameter, which controls how deeply the model thinks. Claude Opus 5.5 uses `medium` as that default, and Claude Fable 5.2 uses `high`. A request migrated from `claude-opus-5-5` to `claude-fable-5-2` without the parameter therefore runs one level higher. The API reports no error, and the only signs are different cost, latency and results. During the migration, set `effort` explicitly and repeat the effort sweep against your own evals.